**Is an ID that the `setup` component saved for a Claude Enterprise MCP tunnel fixed for good? Two people on my team swear it is, and ours was pasted from the wrong ticket.**

It isn't fixed for good. `setup` is the setup component of the MCP tunnel stack in Claude Enterprise, and a value it stored incorrectly can be corrected afterward. That holds for a wrong ID like yours, and it holds equally for a wrong domain. Anthropic treats this as a known case with its own procedure, titled "Wrong domain or ID", whose whole purpose is to correct the value that setup stored. Find the right ID first, confirm it with whoever owns the ticket, and then follow that procedure.